**Q: Activity Feed export is blocked by a 403 and I need it running today. What are my options?**

The Compliance API gives you two routes to a key that `GET /v1/compliance/activities` accepts.

1. Create a new Compliance Access Key (`sk-ant-api01-...`) and include the `read:compliance_activities` scope. It has to be a new key, because scopes can't be added to an existing one.
2. Use a Claude Console Admin API key (`sk-ant-admin01-...`).

The second route has a condition. An Admin API key created while the Compliance API was not enabled for the organization doesn't carry `read:compliance_activities`, so it fails with the same `permission_error`. If yours dates from such a period, create a fresh one while the Compliance API is enabled.